**Can I close my laptop, or switch branches and start the next ticket, while Claude Code looks after my pull request?**

Neither works during a watch, the ongoing pull request work that `/ship` or `/steward` starts. It runs in your Claude Code session, so the session has to stay open, the computer has to stay awake, and the pull request's branch has to remain checked out. Checking out another branch ends the watch.

Claude also edits files in the very checkout that you use. For the next ticket, move to another folder, such as a second clone of the repository, and open a separate Claude Code session there.